The Uber plugin for Claude offers up-to-the-minute fare estimates for on-demand trips, meaning trips that are taken immediately. Its users can also compare ride options across Uber products. For those options, the plugin shows the ETA (estimated time of arrival), pricing ranges and key product features, according to its listing in the Claude marketplace.